**Q: I'm tweaking prompt text in Claude Code and want each request to pick up my edits. Doesn't the system prompt get rebuilt on every request anyway?**

Don't count on that. Claude Code 2.1.267 (September 9, 2026) changed subagents, and sessions started with `--system-prompt` or `--append-system-prompt`, to record the system prompt and tool definitions once instead of re-rendering them. The purpose was prompt-cache stability.

For iterating on prompt text, the same release added a flag:

```bash
claude --system-prompt-snapshot off
```

With `--system-prompt-snapshot off`, Claude Code renders the system prompt fresh on every request and does not reuse the prompt recorded for the conversation. That is the option meant for the editing you describe.